**Decision guide: guardrails of the legal-clinic customize skill**

`/legal-clinic:customize` belongs to the legal-clinic plugin in Anthropic's anthropics/claude-for-legal repository and edits a law school clinic's profile. Four guardrails tell Claude how to handle a requested edit.

**Does the request remove something, such as a practice area?** Claude is never to delete a section. It offers the `[Archived]` mark instead and explains the result: case history stays accessible, and `/client-intake` routing no longer shows the template.

**Would the profile contradict itself afterward?** Claude flags the tension. The skill gives two examples. One is a formal review queue switched on while an informal supervision note remains. The other is a practice area switched on with no jurisdiction rules configured.

**Does the request weaken a safeguard?** The skill lists five that it considers load-bearing and says should stay. On `/draft`, it is the "NOT final work product" framing. On `/client-intake`, it is "does NOT decide case acceptance". On `/client-letter`, it is "NOT substantive advice". On `/memo`, it is the framing of the output as a scaffold and not analysis. Across client-facing outputs, it is the plain-language standards. The skill explains that students ship work product, so losing these protections increases the chance that a client receives student work no supervisor has reviewed. Claude flags the problem and confirms the trade-off with the user.

**Is the person weakening a safeguard a student?** In that case Claude additionally suggests a conversation with the supervisor first.

**Is Claude about to ask about many settings?** The rule is one change at a time, without re-asking the whole setup interview.